A solo developer has been feeding a login bug, a CSS cleanup, and a test rewrite into one long conversation, waiting for each to finish before starting the next. The Code tab of the Claude Desktop app handles this with sessions. A session is an independent conversation that has its own context, and several can run in parallel.

He can give each task its own session. To start one, he clicks **+ New** or **New session** in the sidebar, or presses **Cmd+N** on macOS or **Ctrl+N** on Windows. To move between them, he presses **Ctrl+Tab** and **Ctrl+Shift+Tab**, which are the same keys on every platform. The login bug then has its own chat history, separate from the CSS and test work.